**`version.id` and `version.created_at`**

`version.id` and `version.created_at` are attributes of the object that `client.skills.versions.create` returns in the Anthropic Python SDK. That method adds a new version to an existing custom skill for Claude. `version.id` holds the ID of the version that was just made, and `version.created_at` tells when it was created.

```python
from anthropic.lib import files_from_dir

version = client.skills.versions.create(skill_id=skill_id, files=files_from_dir(skill_path))
print(version.id)          # ID of the new skill version
print(version.created_at)  # when the version was created
```